**I assumed `users.remove` in the Anthropic TypeScript SDK was also how you log someone out. Is that right?**

No. Removing a user and signing a user out are separate beta methods on `client.beta.organization.users`, with different endpoints and different return types.

```ts
// DELETE /v1/organizations/users/{user_id}
client.beta.organization.users.remove(userID);

// POST /v1/organizations/users/{user_id}/sign_out
client.beta.organization.users.signOut(userID, { ...params });
```

Calling `remove` takes the user out of the organization. It accepts only the user ID, sends a DELETE, and returns `UserRemoveResponse`. To sign a user out, call `signOut` instead. That method accepts the user ID plus a params object, sends a POST to the `sign_out` path, and returns `BetaOrganizationUser`. In both snippets, `client` is your Anthropic SDK client.